**Which installer goes first?**

An org-chart renderer needs a system graphing tool plus a Python data library in its agent's sandbox. The developer has been shuffling the keys of the configuration dictionary, trying to control the installation sequence.

The sequence is already defined. In a Claude Managed Agents (beta) cloud environment, the package managers under `packages` run in alphabetical order: `apt`, `cargo`, `gem`, `go`, `npm`, `pip`. They install into the sandbox before the agent uses it. In this Python example, `apt` runs ahead of `pip`:

```python
environment = client.beta.environments.create(
    name="org-charts",
    config={
        "type": "cloud",
        "packages": {
            "pip": ["pandas"],
            "apt": ["graphviz"],
        },
        "networking": {"type": "limited", "allow_package_managers": True},
    },
)
```

Because networking is `limited`, `allow_package_managers` is set to `True`; without it the API returns a 400 error.